**Exercise with answers: repair the broken bookmarks for Claude Fable 5.1**

A shared bookmark file for Claude Fable 5.1 lost its labels in an export, leaving three bare addresses:

```text
A  https://platform.claude.com/docs/en/release-notes/system-prompts/claude-fable-5-1
B  https://www.anthropic.com/claude-fable-5-1-mythos-5-1-system-card
C  https://platform.claude.com/docs/en/about-claude/model-deprecations
```

**Task 1.** A product manager wants to read the prompt that Claude Fable 5.1 uses on claude.ai and in the Claude apps. Pick the bookmark.

*Answer: A.* The path shows where the page is kept: inside `release-notes`, under `system-prompts`, ending in the model's name.

**Task 2.** One bookmark points outside the Claude Platform documentation. Identify it and say what it holds.

*Answer: B.* Its host is www.anthropic.com, whereas the system prompt in A is published on platform.claude.com. B is the system card, the record of safety evaluations and deployment decisions, written for Claude Fable 5.1 and Claude Mythos 5.1 jointly. Claude Mythos 5.1 offers the same capabilities only to organizations verified through Anthropic's verification programs.

**Task 3.** An engineer planning next year's roadmap asks whether Claude Fable 5.1 is still active and what has been committed about its retirement.

*Answer: C.* "Model deprecations" is the page for lifecycle status and retirement commitments. Claude Fable 5.1 is Active (legacy), and it will not be retired sooner than September 1, 2027.

**Task 4.** Write a label for each line.

*Sample answer:* A, "System prompt (claude.ai and Claude apps)". B, "System card (Fable 5.1 and Mythos 5.1)". C, "Lifecycle and retirement".